`redacted` blocks flow in one direction only in Claude Managed Agents (beta). A client may receive one as a placeholder for guidance from the advisor, the model an agent consults mid-turn, but an event that a client sends containing one is rejected with a 400 validation error. On the receiving side, write the handler to accept `text` blocks and `redacted` blocks alike, because an advisor model's policy on readable advice can change without any change to the API. Advisors are not available on Amazon Bedrock.